# Briefing: how Dust works with Anthropic's technology

**Company.** Dust is a software startup based in Europe that builds on the Claude Platform. It offers a shared workspace for human-agent collaboration, where teams create, deploy and manage model-agnostic agents tied into company knowledge, tools and workflows. Those agents both read from and write to a company's stack, for example by updating the CRM or starting a workflow, and no code has to be written.

**Scale.** More than 300,000 agents had been deployed in total by teams using Dust, at companies like Datadog, Vanta and 1Password, according to Anthropic's case study.

**Claude as a model option.** A customer chooses the model for any Dust agent from a dropdown menu, with no code changes. Beneath the interface, Claude and every other model get their own prompting and context strategy. Of its model comparisons, Dust said: "Claude consistently stood out on the criteria that matter most: instruction-following, nuanced writing, and reliable tool use." The case study does not specify which Claude versions were compared.

**MCP as the integration layer.** The Model Context Protocol (MCP) is the open standard Anthropic created for connecting models to tools, and Dust plays both roles in it. Acting as a client, it lets agents create an issue, update a CRM record or query a database through one standard interface, with no custom integration for each tool. Acting as a server, it exposes its own agents and context to other MCP-aware systems.

**Claude Code in-house.** Dust's engineers use Claude Code in three ways: as a day-to-day coding partner, as a GitHub Action reviewing pull requests, and for turning well-scoped tasks into ready-for-review PRs. One engineer built a skill that pulls company context from Dust mid-session.